A protocol writer dislikes tools that go silent for a long time and then hand over conclusions she cannot trace. Anthropic's clinical-trial-protocol skill, in the healthcare plugin, gives Claude two working rules for its research step. The first is to be thorough, because protocol quality depends on good research. The second is to always report status, so that the user sees database queries and document reviews in real time. The skill supplies message formats for this, including these:

```
🔍 Searching [DATABASE] for [terms]...
📄 Reviewing [TYPE]: [name/number]...
✓ Found [N] results: [summary]
```

Other formats cover regulation lookups and searches with no direct matches, where Claude says it is expanding to an alternative. The writer can follow each search and review as it happens.